**Members and Analytics: the one-week check**

Organization settings > Members and Analytics are the two places that a Claude Team or Enterprise admin visits a week after staff invitations go out. In Members, the admin resends any invitation that is still pending. Analytics, opened from the user menu, shows who has started using Claude. Claude Academy's nonprofit tutorial places this check at the start of keeping an AI use policy rollout current.